`agents.create()` becomes an anti-pattern in Claude Managed Agents when it executes on every script run, every request or every cron tick. Each execution adds create latency and leaves another agent object behind, orphaned once the run ends, and the habit defeats the versioning model. The fix is to hoist the call into one-time setup, persist the ID it returns, and leave only session creation in the repeated path (Python SDK):

```python
session = client.beta.sessions.create(
    agent=AGENT_ID,  # persisted during setup
    environment_id=ENVIRONMENT_ID,
)
```